**Auto mode's pause thresholds and API safety check denials**

Not every denial in Claude Code counts toward auto mode's pause thresholds. The exception covered here is a denial caused by a separate API safety check that blocked the request to the classifier, the model that classifies actions, because of earlier conversation content. Claude Code denies the action, tells Claude that this isn't a judgment that the action is unsafe, and leaves the denial out of the count. Before v2.1.225, Claude Code counted these refusals toward the thresholds and returned the same rejection message as a genuine classifier block.